**What links the monday CRM plugin to monday**

Tomasz looks after business software for a regional freight broker. A sales colleague has asked him to add a Claude plugin that works with the company's monday deal records, and before he agrees he wants to know what it uses to reach monday: the official link, or something else.

The Claude marketplace listing for the monday CRM plugin answers directly: it is "Built on the official monday MCP connector." MCP stands for Model Context Protocol, and the connector is the piece that joins Claude to monday. The plugin, which lets people run their monday CRM in plain language, sits on top of that official connector.

Tomasz can check further himself. The listing at https://claude.com/marketplace/plugins/monday-crm includes a "View source" link to the plugin source.